Scripts are how an agent uses tools in a Claude Managed Agents session with async tools (beta). In such a session, the agent can't call its built-in, MCP, and custom tools directly. It writes short scripts that call them, and Anthropic's servers run those scripts. Calls to all three kinds of tool can run while the agent continues with other work.